August 17, 2026, was the cutoff that Anthropic gave Claude Console users in a notice dated July 17, 2026. Export options were offered from a banner and under Organizational Settings for any data worth keeping. Exporting mattered because evals, variables, and saved prompts had no support in the updated tool at platform.claude.com/playground. The tool losing access on that date was the legacy Workbench, located at platform.claude.com/workbench.